# Reading the output: three diagnostic commands for Claude Managed Agents on Kubernetes

Several checks on a self-hosted Claude Managed Agents install give answers that are easy to misread.

## 1. Can a sandbox reach a blocked address?

A sandbox refuses to start if it can connect to an address that should be blocked. Before an upgrade in `closed` or `gateway` egress mode, repeat those startup checks manually, once per address and port that the mode tests. Use a running sandbox pod in which no session has run a command.

```bash
kubectl -n cma exec <pod-name> -c worker -- nc -z -w 3 <address> <port> && echo reachable
```

| Output | Meaning |
| --- | --- |
| `reachable` | The startup check would fail. |
| Only an exit code from `kubectl` | The address is blocked. |
| An error about the pod or `nc` | The test never ran. |

## 2. Does a deleted session still hold a volume?

```bash
kubectl -n cma logs deployment/cma-dispatcher --since=6m \
  | grep "could not check the claim's session" | grep "403 Forbidden"
```

A matching line names, after `session_id`, a session that appears deleted but has a volume. Silence is inconclusive, since the dispatcher logs these lines every 5 minutes. Wait that long and rerun. If the session remains absent, try `kubectl -n cma get sandboxes -l anthropic.com/session-id=<session-id>`: no result means the volume is gone.

## 3. Is the session really deleted?

Forward the port, set `ANTHROPIC_API_KEY`, and run:

```bash
ant --base-url http://127.0.0.1:8400 beta:sessions retrieve --session-id <session-id>
```

A printed session still exists, so stop. Only `404 Not Found` with `Session not found` justifies `kubectl -n cma delete sandboxes -l anthropic.com/session-id=<session-id>`, which also removes the files unless the reclaim policy is `Retain`.

Outside GKE, write `sandboxclaims` wherever `sandboxes` appears.